A software engineer is reading through Anthropic's healthcare plugin for the first time, trying to work out where step-by-step instructions are kept and where the larger batch jobs are.

The Claude for Healthcare plugin, in the anthropics/healthcare repository, is laid out in three directories:

- `skills/` holds procedures Claude reads: steps, templates and domain reasoning.
- `agents/` holds specialists to which skills and workflows delegate narrow judgments.
- `workflows/` holds pipeline jobs that fan out, verify and roll up, and these are run via `/workflows`.

The step-by-step material he wants is under `skills/`, in places such as `skills/prior-auth` or `skills/contracts`. The larger jobs are under `workflows/`. When either a skill or a workflow hands off a narrow judgment, the specialist that receives it is found in `agents/`.